When an agency has no further use for one of its Claude for Government organizations (a workspace holding users, seats and settings), the tenant administrator contacts Anthropic and asks to have it deactivated. That step also deactivates any users who remain in it, leaving them unable to sign in. Deleting the organization from the Organizations page is not possible.